An audit tool at a regional bank makes one call for Claude Enterprise member caps and one call for member costs, then joins the results. The totals look low, and several known heavy users have a cost but no matching cap.

A single call returns a single page. Both the Spend Limits API, which reports members' caps, and the Usage and Cost Analytics API, which reports their spend, paginate with an opaque cursor: a token that marks where the next page starts and is not meant to be interpreted. To cover the whole organization, set an explicit `limit` on each list request and go through every page of both APIs before joining anything.

The calls use an Enterprise Admin API key with `read:spend_limits` and, for the cost endpoint, `read:analytics`. Only Claude Enterprise organizations have the Spend Limits API; Claude Platform (Claude Console) organizations do not.